**Which tools cover boards and context when Claude works in Miro**

For boards themselves, Claude has `board_create`, `board_list_items` and `board_search_boards` when it is connected to Miro. For context, it has `context_explore` and `context_get`. All five tool names belong to the Miro connector, the claude.com marketplace integration through which Claude summarizes existing Miro boards, searches them or builds new ones from scratch.